**Requests arrive in our Claude Managed Agents queue one after another. I heard that streams of requests never use outcomes. True for all of them?**

That overstates the rule. What counts is what each request turns into. In Managed Agents (beta), an outcome is a rubric-graded goal sent as a `user.define_outcome` event, and a request that becomes its own deliverable still gets one in its session. A pull request opened for each issue is the typical case: every PR is a deliverable, so each of those sessions has an outcome. A request that ends in a reply or a short answer gets no outcome and is handled with plain `user.message`. Sort your queue by that distinction.